A QA engineer looks at a pull request with one red check from an advisory bot and cannot tell whether it is holding up the merge. She wants the team's status page to show only the failures that count.

The project-artifact skill, part of a Claude Code plugin in anthropics/claude-plugins-official that publishes project status pages, defines a PR's gating CI state as the output of this command:

```bash
gh pr checks <n> --repo <repo> --required
```

Here `<n>` is the PR number. Failures from advisory bots are not blockers under the skill's rules, and Claude is told to mention them only when they need an action. The red advisory check she found would appear on the page only if someone had to do something about it.